# How to stop Web Fetch from opening one site in Claude Desktop on 3P

Web Fetch is the built-in tool that retrieves the contents of a URL. In Claude Desktop on third-party (3P), an administrator can take one site away from it and leave other sites alone.

1. **Write two entries.** The entry for a domain leaves out subdomains such as `www.example.com`, so pair it with a wildcard entry in `disabledBuiltinTools`:

   ```json
   ["WebFetch(domain:example.com)", "WebFetch(domain:*.example.com)"]
   ```

2. **Skip the tool picker.** It has no way to name a site, and choosing `WebFetch` in it removes Web Fetch for every site.

3. **Import the full configuration as JSON.** Both the in-app configuration window and the Enterprise Admin Console take single-site entries this way. An import in the console replaces your configuration, so begin with the current configuration and add the entries to it.

4. **Confirm the reach.** The entries apply to Web Fetch in Code sessions. In Claude Desktop 20.24353.0 or later they also apply to Web Fetch in the Claude tab. They have no effect on Web Search or on the shell commands of a task.

## Limiting the block to Code sessions

To keep an entry for Code sessions only, write it as an object with `surfaces`, a form that requires Claude Desktop 19.9903.0 or later. Keep one plain name in the list beside it. `mcp__none__none` works because it matches no tool.

```json
[{ "tool": "WebFetch(domain:example.com)", "surfaces": ["code"] }, "mcp__none__none"]
```

Do not put this object in the configuration of a Claude apps gateway, because the gateway doesn't start with such an object in it.